# Edit, Write or NotebookEdit: how Claude changes files in the TypeScript Agent SDK

An agent built with the TypeScript Agent SDK has three built-in tools that change files and one, `Read`, for looking at them. Each tool has a typed input, the object that Claude supplies when it calls the tool. The right tool depends on the kind of change.

**A known piece of text must change.** `Edit` performs exact string replacements in files. Its input type, `FileEditInput`, requires three strings: `file_path`, `old_string` and `new_string`. The boolean `replace_all` is optional.

**A whole file must be created or replaced.** `Write` puts a file on the local filesystem. `FileWriteInput` has only two fields, `file_path` and `content`, and both strings are required. If a file already exists at that path, `Write` overwrites it.

**The target is a Jupyter notebook cell.** `NotebookEdit` edits cells in notebook files. `NotebookEditInput` names its path field `notebook_path` rather than `file_path`, and it also requires `new_source`. The optional fields are `cell_id`, `cell_type` (`"code"` or `"markdown"`) and `edit_mode` (`"replace"`, `"insert"` or `"delete"`).

**Nothing should change yet.** `Read` opens local files, including text, images, PDFs and Jupyter notebooks. Only `file_path` is required in `FileReadInput`. The numbers `offset` and `limit`, the string `pages` for PDF ranges such as `"1-5"`, and the boolean `allow_large` (Agent SDK v0.3.296 or later) are optional.

| Tool | Input type | Required fields |
| - | - | - |
| `Edit` | `FileEditInput` | `file_path`, `old_string`, `new_string` |
| `Write` | `FileWriteInput` | `file_path`, `content` |
| `NotebookEdit` | `NotebookEditInput` | `notebook_path`, `new_source` |
| `Read` | `FileReadInput` | `file_path` |